**Troubleshooting shared Claude projects (Team and Enterprise plans)**

*The group is missing from the "Add people or groups" field.* Sharing a project with a group is a beta feature that requires an Enterprise plan. Confirm that an admin has turned on "Share projects with this group" in that group's visibility settings. If this was done recently, wait, because a newly visible group can take a few minutes to appear. In the results, it shows a group icon and the label Group.

*A group member still cannot open the project.* Check that the share was completed: after selecting the group, you choose "Can view" or "Can edit" and click "Share." Access changes can take up to five minutes to apply. Next, check the person's organization. A group can span child organizations, but the project stays scoped to the organization it belongs to, and only group members who also belong to that organization get access.

*Someone opened the project although the group isn't visible to their organization.* This is expected. Group visibility decides who can find the group in the picker and does not decide who can reach a project that is already shared.

*A person doesn't know where a shared project is.* Projects shared with a user appear in the "Shared with you" tab of the Projects section. An email notification also reports the new project and the permission level.

*A member can't see a colleague's chat.* Chats in a project are not shared by default. The colleague clicks "Share" in the chat's upper right corner and then "Share" in the pop-up, which creates a link to a snapshot of all earlier messages and any artifacts. Messages sent afterward remain private by default.